Two values are needed to run an Anthropic MCP tunnel with manual credentials: a Domain of the form `abcd1234.tunnel.anthropic.com`, and a Token that is hidden until the eye icon is clicked. Both are shown in the Connection section of the tunnel's page. The tunnel itself is made first, with the "Set up programmatic access" option left off, under Manage → MCP tunnels → New tunnel in the Claude Console. The mcp-tunnels plugin's `/create-docker-mcp-tunnel` command hands this step to the user.